# Worked Example: One Task Through the Description-Discernment Loop with Claude

This example applies the loop from Claude Academy's course "AI Fluency: Framework Foundations" to a single task. Maya runs a community garden and is writing a spring planting guide with Claude. The loop has four steps for every task: Describe, Discern, Refine and Integrate.

**Describe.** Maya begins with Product Description, which names the output and its format, style, length and level of detail: "Write a 400-word guide for beginners, in a friendly style, with a heading for each month." She adds Process Description, which guides how Claude should approach or think about the task and names any methods, frameworks or steps to follow: "List the crops first, group them by planting month, and only then write." She also says how she wants Claude to engage with her along the way.

**Discern.** She judges the quality of the draft. Suppose the tone suits her readers, but the March entry carries too much detail for beginners.

**Refine.** Her feedback covers what worked and what didn't: "The tone is right. March is too technical." She sharpens her description by asking for no more than three crops per month, then requests new versions until she is satisfied.

**Integrate.** Now her own expertise and judgment enter. She adds what she knows about the garden's shaded beds, keeps the monthly headings, rewrites the introduction and drops one crop that members never grow. Deciding what to keep, modify or discard falls to her, and she takes responsibility for the final guide.

Her project plan also lists a volunteer schedule and a welcome letter. She runs the same four steps on each of them until the project is finished.